**Where should fetched web pages and emails go in my Claude API request?**

*My agent reads web pages and inbound mail. I was going to paste that text into the system prompt so Claude has it as context.*

Leave it in `tool_result` blocks, and keep it out of `system` prompts and plain user `text` blocks. Web pages, incoming email, user uploads and third-party API responses come from sources you don't control. Anyone able to influence that material could plant instructions in it aimed at redirecting Claude, an attack called indirect prompt injection. Handle all of it as untrusted content. Returning it as the result of the tool that fetched it is one measure, and further hardening against prompt injection can be added on top.